**Does GitHub's token only name the repo, or does it also say things like who triggered the run and on which branch? I'm drafting an Anthropic federation rule.**

It says a good deal more than the repository. A decoded GitHub Actions identity token is a set of claims (named fields) describing the workflow run, and in Workload Identity Federation your Anthropic federation rule matches against them to control access to the Claude API. A push to `main` decodes like this:

```json
{
  "iss": "https://token.actions.githubusercontent.com",
  "sub": "repo:your-org/your-repo:ref:refs/heads/main",
  "aud": "https://api.anthropic.com",
  "repository": "your-org/your-repo",
  "repository_owner": "your-org",
  "ref": "refs/heads/main",
  "sha": "abc123...",
  "workflow": "CI",
  "actor": "octocat",
  "event_name": "push"
}
```

Here `actor` holds the user, `ref` holds the branch reference, `event_name` holds the trigger, and `aud` holds the audience that the job asked for.